teable-assistant-ops, included in the Teable plugin for Claude, operates Teable projects through the `teable` command-line interface (CLI). Its scope covers tables, fields, views, records, SQL queries, automations, headless routines and apps. It has one stated condition of use: it requires an environment that can run shell commands.